Skills for Claude are written by Anthropic's legal team to streamline review of specific document types, such as NDAs (non-disclosure agreements) and third-party vendor agreements. They belong to the team's contract redlining workflow, in which Claude compares versions and recommends language. Anthropic reports that this workflow has reduced redlining from hours to minutes per agreement.